To get a Claude Managed Agents session working toward a deliverable that an independent grader verifies, give the session a task description, a rubric and an iteration cap in one event. In Python, that event goes through `client.beta.sessions.events.send` with the beta flag `managed-agents-2026-04-01`, and its type is `user.define_outcome`. The grade-and-revise loop that it begins belongs to the beta feature called Outcomes.

```python
client.beta.sessions.events.send(
    session.id,
    betas=["managed-agents-2026-04-01"],
    events=[{
        "type": "user.define_outcome",
        "description": TASK,  # what to make
        "rubric": {"type": "text", "content": RUBRIC},  # how to check it
        "max_iterations": 5,
    }],
)
```